**`Claude Code could not save` after a `claude -p` run**

This stderr line follows a non-interactive `claude -p` run when the disk is full or your disk quota is used up, so Claude Code couldn't save everything from the run:

```text
Error: Claude Code could not save all of this session's transcript under /Users/you/.claude because the disk is full (ENOSPC). If you resume this session, part of the conversation may be missing. Free up space on that disk before the next run.
```

When the unsaved data is the transcript, a resumed session may lack part of the conversation.